`curl` piped into `jq` prints the claims of a Google identity token, which is how you verify Workload Identity Federation for the Claude API. Run it from inside the Google Cloud workload:

```bash
curl -sS -H "Metadata-Flavor: Google" \
  "http://metadata.google.internal/computeMetadata/v1/instance/service-accounts/default/identity?audience=https://api.anthropic.com&format=full" \
 | jq -rR 'split(".")[1] | gsub("-";"+") | gsub("_";"/") | @base64d | fromjson'
```

Confirm that `iss` is `https://accounts.google.com`, that `aud` is `https://api.anthropic.com`, and that `email` equals the address in your federation rule. The token exchange comes next.